A print reseller is preparing a quote for a customer. A rough figure is risky for her, because if the real cost turns out higher after she has named a price, the difference comes out of her margin.

The Print.com connector for Claude is meant for this job. According to Print.com, the connector gives real-time pricing: an exact price for any specific product configuration, meaning the product with all its chosen options. Print.com says this makes quotes accurate before the user commits. The reseller sets up the exact configuration her customer wants in a conversation with Claude and asks for its price, which the connector supplies. Its tools include `get_product_price`.